**How do I stop the Anthropic SDK from emitting its own spans?**

Span emission is enabled unless you disable it. You might want it disabled for a client when a separate tracing library already covers the Anthropic SDK's calls. The way to do it depends on where you configure things. In the environment, set `ANTHROPIC_OPEN_TELEMETRY=false`. Go code uses `option.WithoutOpenTelemetry()`, Rust code uses `.open_telemetry(false)`, and Python code builds the client like this:

```python
from anthropic import Anthropic

client = Anthropic(open_telemetry=False)
```

All of these are forms of the `open_telemetry` option for OpenTelemetry tracing.